**Close in the Claude Marketplace**

Close is a listing in the Claude marketplace that links Claude with Close CRM, a customer relationship management system that holds sales data. The listing states its purpose in one line: "Connect Claude to Close CRM to securely access and act on your sales data."

The component that makes the connection is the Close MCP server. MCP stands for Model Context Protocol, the protocol over which the server joins Close to Claude. The listing describes the server as "a secure, standardized interface that lets Claude directly access and interact with your Close data," and says that the connection lets Claude use Close as a trusted system of record.

Reading is the first capability. Once connected, Claude can read Close data, and the listing gives four examples of it: leads, contacts, opportunities and activities. This access has a condition attached. What Claude can read is based on the user's own Close permissions, so the permissions that a person holds in Close determine the data that is available to Claude.

The listing names three kinds of work that the server enables. Claude can answer questions, it can summarize information, and it can perform actions in Close. These match the two verbs in the listing's opening line, which promises that Claude can both access sales data and act on it.